Pedagogical transparency is a principle of assignment design taught in Claude Academy's Teaching AI Fluency course. It means being clear with students about what is assessed: the process of collaborating with AI counts, not just the outputs. The lesson "Designing assignments for AI Fluency" lists it as one of three key principles, the other two being authenticity and iteration.